**Why a Managed Agents agent skipped an image or document**

An agent in a Claude Managed Agents session (beta, Claude API) carries on when it cannot use an image or document, and a `session.error` event gives the reason. If the File behind the image or document is gone, or still exists but is inaccessible to the session, the error type is `file_not_found_error`. Content that could not be read is reported under another type, `media_processing_failed_error`. Each error includes `message` and `retry_status`.